A conversation held on one computer does not appear on a second device or in a different browser, and chats from Claude for Excel do not show up in Outlook's history. Both behaviors come from the way Claude for Outlook stores chat history. The add-in keeps it in the browser's local IndexedDB store without any syncing, and ties it to the specific combination of add-in surface (such as Excel or Outlook), user ID, and organization ID.